**Running `egress-check.sh` under the rule on a Linux VM**

`egress-check.sh` tests the runner egress rule, which limits what runners behind Claude Code's self-hosted Agent Proxy (public beta) can reach. After a control run outside the rule, run it under the rule on a throwaway Linux VM. Use the settings of the runner unit, passed to `systemd-run`:

```bash
sudo systemd-run --quiet --pipe --wait -p User=claude -p NoNewPrivileges=yes -p CapabilityBoundingSet= -p 'RestrictAddressFamilies=AF_UNIX AF_INET AF_INET6 AF_NETLINK' -p 'SystemCallFilter=~@keyring io_uring_setup io_uring_enter io_uring_register' -p SystemCallErrorNumber=EPERM -p SystemCallArchitectures=native -p TemporaryFileSystem=/run:ro -p PrivateTmp=yes bash -s < egress-check.sh
```

The command feeds the script to `bash` on standard input and runs it as the `claude` user.